Some legal workflows run on a schedule and involve keeping watch on a feed. Anthropic lists five of this kind in its legal repository: launch radar, diligence grid, regulatory feed monitor, docket watcher and renewal watcher. They are supplied as managed-agent cookbooks, which form one of the four kinds of content in Claude for Legal, the collection of reference agents, skills and data connectors on GitHub.